**My `claude -p "/goal ..."` run has printed nothing for ages. Is it hung?**

Silence alone doesn't mean so. With the default text output, a non-interactive Claude Code run prints Claude's final response when the goal's loop ends. A `/goal` keeps Claude taking turns until its completion condition resolves, so one that needs many turns can look stuck while it is working.

To watch progress, add `--output-format stream-json --verbose`, which emits each message as the loop runs:

```bash
claude -p "/goal CHANGELOG.md has an entry for every PR merged this week" --permission-mode auto --output-format stream-json --verbose
```

If you decide to end the run early, Ctrl+C interrupts the process and stops the goal.